**Printing a subagent's output live in Python**

To watch a child thread write in a multiagent Claude Managed Agents (beta) session, print each incremental piece as it comes, then show the finished message as the record. Pieces arrive in `event_delta` events at `event.delta.content.text`, while the final wording lives in the `text` blocks of the buffered `agent.message`. The connection that delivers both for a child thread comes from `client.beta.sessions.threads.events.stream`.

```python
with client.beta.sessions.threads.events.stream(
    child_thread.id, session_id=session.id, event_deltas=["agent.message"]
) as stream:
    for event in stream:
        if event.type == "event_delta":
            print(event.delta.content.text, end="")
        elif event.type == "agent.message":
            print()
            print("".join(b.text for b in event.content if b.type == "text"))
        elif event.type == "session.thread_status_idle":
            break
```